**Comparison: three profile changes and their downstream effects in legal-clinic**

The customize skill (`/legal-clinic:customize`) of the legal-clinic plugin, found in Anthropic's anthropics/claude-for-legal repository, has Claude explain what a profile change will affect before saving it. The skill gives three sample explanations.

| Change | Commands affected | Effect the skill describes |
|---|---|---|
| New practice area | `/client-intake`, `/draft`, `/memo`, `/client-letter`, `/research-start` | Intake sends matters of that type through the new template; drafting, memos and letters use the practice-area prompts; research adds the corresponding Westlaw search terms |
| Informal supervision to formal review queue | `/supervisor-review-queue` | The queue becomes active and holds student output for supervisor sign-off before it goes to the client |
| New semester rollover | `/ramp` | The prior semester's active cases are archived, matters flagged as continuing carry forward, and incoming students are prompted through `/ramp` |

Of the three, the new practice area names the most commands. It relates to the Clinic profile section, which lists active practice areas and case type limits alongside the clinic name, host school and faculty lead. The Jurisdiction section is relevant as well: it records the primary state, courts, agencies and local rules path, and the skill treats an active practice area with no jurisdiction rules as an inconsistency to flag.

The supervision change edits the Supervision style section, which offers two options, informal or a formal review queue. A formal queue also specifies who reviews what before work goes out.

The rollover depends on input from the user, who identifies which matters are continuing.